Order matters for two files at the end of an eval hill-climb, the iterative tuning of a Claude-powered app against a fixed eval. `narrative.md` is rewritten first. After that, the file that users open for case-by-case detail is built one final time, with the full or lite builder as during the earlier rounds. That second file is `report.html`.